**I've been reluctant to ask Claude Tag about HubSpot leads in case it edits or reassigns something. Is that a real risk?**

The HubSpot connection in Claude Tag is created with read scopes, meaning permissions to read data. Prompts in the Slack channel pull CRM records and don't change them. A question like this one returns information and leaves the leads as they are:

```text
@Claude which leads from last month's webinar campaign still have no owner, and how long has each been waiting?
```

You get the list of unowned leads and their waiting times in the thread, which shows you which lead to chase first. The prompt doesn't assign owners or alter any record in HubSpot.